**What a grading pilot is meant to expose**

A grading pilot, a few graded cases shown to the owner of a Claude-powered app, looks for three mismatches. One is a case the owner would have scored differently. Another is a quality the owner cares about that goes unmeasured. The third is a penalty for something the owner does not mind. A single differently scored case means the rubric is not ready: it is revised and a fresh batch is shown. The cycle repeats until owner and grader agree, and the final version needs an explicit yes.